**Claude Opus 5.6, Claude Sonnet 5.6, Claude Opus 5.5: thinking is always on**

Claude Opus 5.6, Claude Sonnet 5.6 and Claude Opus 5.5 keep thinking on for every Claude API request. Omitting the `thinking` parameter works, and so does `{ type: "adaptive" }`, which is equivalent. `{ type: "disabled" }` returns a 400 at every effort level, where effort is the `output_config.effort` setting. A thinking budget also returns a 400. This TypeScript SDK call to Claude Opus 5.6 runs with thinking:

```typescript
const response = await client.messages.create({
  model: "claude-opus-5-6",
  max_tokens: 16000,
  messages: [{ role: "user", content: "What is 27 * 453?" }],
});
```